`validate()` is a method on Anthropic Java SDK response objects that checks upfront whether the response is completely well-typed. Without validation, the SDK by default reports a type mismatch only when the affected property is directly accessed. The method chains onto the request call, and the result is assigned to a `Message`. Here `client` is an `AnthropicClient` and `params` is a `MessageCreateParams`:

```java
import com.anthropic.models.messages.Message;

Message message = client.messages().create(params).validate();
```